To make a self-hosted Claude Managed Agents server accept tokens from your OpenID Connect provider, add that provider as an entry under `auth.issuers`. You can't pass this list through the environment. Write it in the settings file, which is `compose.config.yaml` on Docker Compose and the `server.config` value of the server Helm chart on Kubernetes. No issuer is listed by default. Each entry that you add needs a label (`name`), the issuer's URL (`issuer_url`) and the accepted `aud` claim values (`audiences`).